Priya, a data engineer, wants Claude's sessions to read Cloud Storage without anyone pasting a key into claude.ai. The self-hosted Agent Proxy for Claude Code can create tokens as its own Google Cloud identity, through a secrets file entry with `identity: gcp_access_token` or `identity: gcp_id_token`.

After adding or changing the entry, she restarts the proxy. On claude.ai she adds a new custom connector to a Claude Tag bundle and enters the entry's hosts in **Allowed websites**. She sets **Credential type** to the type matching the entry's `identity` value, in the **Self-hosted agent proxy** group, fills in that type's field, and clicks **Connect**.

This requires permission to manage the whole organization. One of the organization's self-hosted environments must also have an Agent Proxy key that isn't revoked or expired.